Is the prompt behind Claude Opus 4.8 on claude.ai kept secret? It is not. On claude.ai, and likewise in the Claude apps, this model runs with a system prompt whose wording has been made public. Anyone curious about that wording can go to the system prompts overview in the Claude Platform release notes and read the Claude Opus 4.8 entry: https://platform.claude.com/docs/en/release-notes/system-prompts/overview#claude-opus-4-8.